**Side by side, how do the trusted callers differ between the EFS transcripts role and review role?**

The role-name pattern differs, while the account, organization and path checks match. For a customer-held Amazon S3 bucket with Claude Platform's Enterprise Frontier Safeguards (EFS), the transcripts role trusts Anthropic roles matching `anthropic-storage-broker-*`, and the review role trusts those matching `anthropic-review-broker-*`. The review role's ARN checks are:

```yaml
ArnLike: {"aws:PrincipalArn": "arn:aws:iam::804820989669:role/anthropic-review-broker-*"}
ArnNotLike: {"aws:PrincipalArn": "arn:aws:iam::804820989669:role/*/*"}
```

Both roles require a caller in AWS account `804820989669` whose `aws:PrincipalOrgID` equals Anthropic's AWS organization ID. Both also carry the `ArnNotLike` line, which excludes any role that sits under a path. The published review-only template shows the placeholder `o-xxxxxxxxxx` for the organization ID.